An owner who hopes to send an email campaign, plan just one campaign or export a subscriber list will meet limits in Anthropic's Small Business plugin. Sending has no path, because the email connector only reads and drafts. Planning yields multi-channel plans, and single-campaign requests are refused. The audience list counts as exportable in the growth-pulse skill only when a call really hands it back. The connector subject to these limits is Mailchimp.